**Q: I was hoping to run the contracts skill from Claude for Healthcare in a Claude Cowork cloud session so my laptop stays free. Good idea?**

The README for the Contract Reasoning skill advises against it and says to run the skill locally. Document parsing is heavy work and its cache lives on disk, and remote environments such as Claude Cowork's cloud sessions or containerized runners work against both points. Their filesystems are wiped between sessions, so each session re-parses the whole set of contracts from scratch. Their small CPU allocations also make OCR (text recognition) of scanned documents take hours instead of minutes.

On your own machine, the README says, the corpus parses once, is cached by content, and every later question starts instantly.